# Choosing how to run Claude on a Linux machine

The Claude desktop app has a Linux version, currently in beta, and whether it fits depends mostly on the distribution in use.

**Ubuntu 22.04 or later, or Debian 12 or later, on x86_64 or arm64.** These systems meet the requirements, so install the desktop app. It brings three things: Chat, Cowork (the part of the app for longer agentic work), and Claude Code. Inside the desktop app, Claude Code offers parallel sessions, visual diff review, an integrated terminal and editor, and live app preview.

**Another Debian-based distribution.** If it meets the same requirements, the app may work, but such distributions aren't officially tested.

**Fedora, Arch, or any distribution that isn't Debian-based.** The desktop app is the wrong choice here. Run the Claude Code CLI instead.

**A Linux distribution under WSL 2 on Windows.** Install the Windows desktop app, then run sessions inside the WSL distribution.

A second decision concerns credentials. The standard sign-in uses a claude.ai subscription or an organization's SSO. A team that wants the desktop app to work with something else is looking at Claude Desktop on 3P, which covers these alternatives:

- a Claude API key
- Amazon Bedrock
- Google Cloud's Agent Platform
- Microsoft Foundry
- an LLM gateway

As an example, a developer with an arm64 Debian 12 laptop whose company uses Amazon Bedrock has a supported machine and follows Claude Desktop on 3P for access. A colleague on Fedora uses the Claude Code CLI.